Within a day of posting a marketing role, Devon receives hundreds of applications, and nearly every one matches the job description line for line. He suspects many were rewritten by software, and he no longer knows which claims to trust.

Skillfully's CEO, Brett Waikart, has named this problem directly: "Employers are frustrated by resume-driven hiring because applicants can use AI to rewrite their resumes en masse." Skillfully chose not to repair a system anchored to paper credentials. It built interactive simulations, powered by Claude, that place candidates in realistic workplace scenarios. For a recruiter like Devon, attention moves away from what an applicant says they can do and toward the skills the applicant can actually show while working through a scenario.